**Claude B's workload when a Skill is already established**

Claude B, the agent running with an existing Agent Skill loaded, should receive actual tasks from real workflows during iteration, not test scenarios. The developer's part is to record where it struggles, where it succeeds and where its choices are unexpected. Those notes go to Claude A, the instance that helps refine the Skill, and the updated version is tested again. The observe-refine-test cycle continues as new scenarios come up.